**Is the new model better at my work?**

Published scores for a new AI model reveal little about how it will perform on a particular scientist's tasks. A more direct answer comes from keeping a set of the tasks that matter to that scientist and running each new model against it, which settles the question within minutes. Claude Academy's AI Fluency for Scientists (beta) course has learners build this kind of test as their own benchmark.